**Q: I'm about to start my MVP and want to set up the architecture properly. What do I actually do first?**

Anthropic's Founder's Playbook, a guide to building an AI-native startup, offers an exercise to complete before opening Claude Code:

1. Open Claude and describe what you're building: the core problem it solves, the users it serves, and the scale you realistically expect in the next six months.
2. Ask Claude to help define the architectural principles for your MVP (minimum viable product) build, the dependencies to avoid given your constraints, and the tradeoffs you're consciously accepting at this stage.
3. Save the output as CLAUDE.md markdown file(s).

The guide calls this your architectural context document. It is the first artifact of the build, and every subsequent session depends on it.